# Lookup table: what is filling the prompt, and how to reduce it on the Claude API

Input that Claude has to read can be cut by three approaches. *Trimming* takes material out. *Deferring* holds material back until the model asks for it. *Efficient access* lets the model reach into a large source and take only a part. Find the bulky content in the left column.

| Bulky content | Approach | Technique |
|---|---|---|
| Prompt text the task never uses | Trim | Delete it. |
| Oversized images | Trim | Send each image at the resolution the task needs. |
| Old turns in a long conversation | Trim | Use context editing, which clears older content on the server; each clear restarts the prompt cache at that point. |
| Many tool definitions | Defer | Use tool search, so deferred definitions enter the context only when the model loads them. |
| Long instructions | Defer | Move them into skills, which stay out of the context until needed. |
| A long document | Efficient access | Provide a tool that returns just the relevant page or fields. |
| Tabular data | Efficient access | Use code execution, so Claude queries the file in a sandbox. |

Every row has a possible cost. A technique can introduce another call, or move tokens to a different place in the exchange. Where content leaves the prompt and has to be retrieved, Claude may use up turns fetching what it once had in front of it. A manual reached through a page-lookup tool, for instance, may need several lookups for a question that spans chapters. Treat the table as a list of candidates, and keep a technique only after an eval on the application's own tasks supports it.